**Helper binaries on Linux in Anthropic Sandbox Runtime**

Anthropic Sandbox Runtime (srt) is a beta research preview that enforces filesystem and network restrictions on processes at the OS level, without a container. On Linux it builds its sandbox with bubblewrap, and four Linux-only settings control how it locates or invokes the external programs it uses.

Two of them replace a `PATH` search. `bwrapPath` is the absolute path to the `bwrap` (bubblewrap) binary, and `socatPath` is the absolute path to `socat`. Both are strict: if the configured path is not executable, srt reports a dependency error and tries no `PATH` lookup afterwards.

The `seccomp` setting is more forgiving in its basic form. Its `applyPath` field names an `apply-seccomp` binary to use in place of the packaged one, and when nothing exists at that path, the packaged binary is still used. This changes once `argv0` is set. srt then invokes the program as a multicall binary that dispatches on the `ARGV0` environment variable. In that mode `applyPath` is used verbatim, with no existence check, and it must resolve inside the bubblewrap namespace.

The fourth setting, `ripgrep`, describes how srt runs ripgrep for its deny-path scan. Its default value is:

```json
{ "command": "rg" }
```

Anything listed in `args` is passed ahead of the arguments that srt adds itself, and `argv0` overrides `argv[0]` for a multicall binary.

A wrong path therefore has different results by setting. With `bwrapPath` or `socatPath` it is a dependency error, with a plain `seccomp` `applyPath` that points at nothing the packaged binary takes over, and with `argv0` set for `seccomp` the path is not checked for existence at all.